# Questions from companies with several Claude organizations and a vendor's EFS link

These answers are for a company whose software vendor asked it to apply to Anthropic for zero data retention or Enterprise Frontier Safeguards (EFS, in beta). The vendor's link opens the Verification Portal, where companies apply to Anthropic programs.

**Does each of our organizations file its own application?**
No. One application serves the entire company. With more than one Claude organization, pick the one that applies first, and only then open the vendor's link.

**The portal asked how a cloud account is used. Can we fix the answer afterward?**
Linking a cloud account in the application can bring up a choice between internal use and customer use. A later change to that answer can require a support request, so confirm it before you respond.

**How do we know that the application went through?**
Look for **In review** on the application's page after you submit. A message saying that your organization isn't eligible yet means the portal never sent the application, and you will not receive a decision.

**We were approved, yet the page reads "Setup isn't open for this organization yet." What happened?**
The approval stands, but the organization in question can't accept the terms. Click **Contact support**.

**We also call Claude ourselves, outside the vendor's product. Is a second approval needed?**
It is not. The approval obtained from a vendor's link also covers requests that your company sends to Anthropic directly. Setup for them follows the Finish setup steps of the main EFS application page.

**Who can apply?**
Someone with the Organization Admin role in the company's Claude API organization, and in every organization already linked to it in the portal, signed in with a work email address on the company's domain.